**Pre-launch checklist: pointing an existing app at `claude-opus-4-8`**

Work through these items before sending production traffic to Claude Opus 4.8. Each reflects the model as it shipped on May 28, 2026.

- [ ] **Set the model ID.** The value is `claude-opus-4-8`.
- [ ] **Confirm capacity.** Maximum output was 128k tokens. The 1M token context window applied by default on four platforms: the Claude API, Amazon Bedrock, Google Cloud and Microsoft Foundry.
- [ ] **Search the code for sampling parameters.** A non-default value for `temperature`, `top_p` or `top_k` produced a 400 error. Claude Opus 4.7 behaved the same way, so an app already running on that model should be clean.
- [ ] **Review image resizing.** High-resolution input was accepted up to 2,576 pixels on the long edge, the same ceiling as on Claude Opus 4.7.
- [ ] **Decide on effort.** A request that left the effort parameter unset ran at `high`. That default held on every surface, including the Messages API and Claude Code.
- [ ] **List the features in use.** The tool set and platform features matched Claude Opus 4.7. Task budgets, the advisor tool and computer use all supported the new model from launch day.
- [ ] **Revisit short prompts.** Prompt caching, which reuses a repeated prompt prefix, had a minimum cacheable length of 1,024 tokens here, lower than on Claude Opus 4.7. A prompt that was too short to cache before may now qualify.
- [ ] **Find places where instructions change mid-session.** Mid-conversation system messages let Claude Opus 4.8 receive updated instructions in a long-running session without giving up cache hits.